**/comp-analysis with and without connectors**

The commands of the HR plugin (`human-resources`) in anthropics/knowledge-work-plugins work standalone and can also draw on MCP connectors. The `/comp-analysis` skill refers to two such tools by placeholder: `~~compensation data` for market pay data, and `~~HRIS` for a human resources information system. It points users to CONNECTORS.md for unfamiliar placeholders and for checking which tools are connected.

| Need | Without the connector | With the connector |
|---|---|---|
| Market benchmarks | Claude uses web research, public salary data and user-provided context. | With `~~compensation data`, Claude pulls verified market benchmarks by role, level and location. |
| Employee pay data | The user uploads a CSV or pastes comp bands. | With `~~HRIS`, Claude pulls current employee compensation data for band analysis. |

In the manual case, where the user supplies a CSV or pasted bands, the skill has Claude analyze placement, identify outliers and compare the data to the market.

Each connector adds something specific. If `~~compensation data` is connected, Claude also compares the user's bands against real-time market data. If `~~HRIS` is connected, Claude identifies outliers and retention risks automatically, working from the current employee data it has pulled. The first connector therefore supplies figures about the outside market, and the second supplies figures about the company's own staff.

One instruction holds in every setup. The skill's wording is "Always note data freshness and source limitations", and it applies to verified benchmarks from a connected tool just as it applies to web research and public salary data.